A database administrator login is required to restore a self-hosted Claude Managed Agents backup on Kubernetes, where it's used to create, rename, and delete databases. Connect to the `postgres` database with it and create the second database, which receives the backup:

```sql
CREATE DATABASE <database>_restored OWNER <role>;
```

`<database>` and `<role>` come from your connection string. Right afterward, repeat any `CONNECT` restrictions or default privileges that the current database has. Any PostgreSQL role can connect to a new database and read its live session text.